A log-analysis command line tool is written entirely in Rust, and its maintainer wants it to explain stack traces with Claude. She has begun hand-writing HTTP calls to `https://api.anthropic.com` on the belief that her language has no client library.

Rust does have one. A client SDK, a library for calling the Claude API from a given language, exists for Rust, and it is in beta. The other client SDK languages are Python, TypeScript, C#, Go, Java, PHP, and Ruby; Rust is the one in the list that carries the beta label.

She can replace the hand-written calls with the Rust SDK, provided that a beta dependency is acceptable for her tool. If it is not, direct HTTP requests remain possible, because the Claude API is RESTful. The client SDKs are covered at `https://platform.claude.com/docs/en/cli-sdks-libraries/overview`.